The last step of the reconnect procedure for Claude Managed Agents (beta) in the C# SDK applies when the session isn't finished, and it has two parts. First, the client answers every tool call that the whole event history shows still waiting, using the items from `(await client.Beta.Sessions.Events.List(session.ID)).Paginate()`. Second, it starts reading the newly opened stream through `stream.Enumerate()` and skips any event whose ID it has already handled.